# Worked Example: A Revenue Spreadsheet Under applying-brand-guidelines

Suppose Claude is asked for a revenue spreadsheet while using applying-brand-guidelines, the example branding skill in Anthropic's claude-cookbooks repository. The skill's sample brand is the fictional Acme Corporation. The figures below are illustrative.

**Formatting the values.** The skill's data presentation rules fix how each kind of number is written.

| Kind | Raw value | Rule | Result |
|---|---|---|---|
| Count | 12500 | Comma separators for thousands | 12,500 |
| Currency | 4821.5 | $X,XXX.XX | $4,821.50 |
| Percentage | 17.26 percent | XX.X% (one decimal) | 17.3% |
| Date | 15th of March 2025 | Month DD, YYYY | March 15, 2025 |

In tables, numbers are aligned right and text is aligned left.

**Styling the cells.** Row 1 holds the headers, bold and white on Acme Blue. The skill calls for thin Neutral Gray borders and light gray alternating rows for readability. A chart added to the sheet must have no 3D effects or gradients.

**Looking up the colors.** The brand is written as exact values. Acme Blue is #0066CC (RGB: 0, 102, 204), Success Green (#28A745) marks positive metrics, and Error Red (#DC3545) marks negative values. Fonts and the logo are just as precise: a font family with fallbacks beginning with Segoe UI, a hierarchy from H1 to caption giving point size, weight and color, and logo rules for position, size and clear space.

**Checking before finalizing.** Six items are confirmed: the logo is placed and sized properly, colors match the palette exactly, fonts are consistent, no typos or grammatical errors remain, the data is presented accurately, and the tone stays professional.